**Q: Half the MCP servers I use ship no output schema. I figured code mode was off the table for those tools. Is it?**

No, those tools are still usable. In programmatic tool calling ("code mode"), a Model Context Protocol (MCP) host generates typed functions that model-written code calls inside a sandbox, and `outputSchema` is optional for each tool. When it's missing, prefer the simple path: give the result a generic type such as `any` or `string`, move on, and handle the unstructured output downstream. What you give up is the precise return type that a schema would have allowed. The real fix lies with the server authors, who should provide an `outputSchema`.